**Why an MCP server starts in the main checkout**

You might expect MCP servers to launch inside the isolated copy when a Claude Desktop Code tab session has **Worktree** turned on. For stdio servers defined in `.mcp.json`, in `~/.claude.json`, or by plugins, the starting folder is the repository's main checkout. Exceptions exist: an SSH session opened on a repository subfolder is one case where they launch in the worktree. Whichever folder a server starts in, that is the value of its `CLAUDE_PROJECT_DIR` variable.